Running an agent simulation from an AI assistant involves simulation cases and simulation suites. A case is made with `create_simulation_case` and removed with `delete_simulation_case`. A suite is made with `create_simulation_suite`, run with `execute_simulation_suite` and removed with `delete_simulation_suite`. The simulated agents are AI voice agents that make and take phone calls, and the five tools belong to the Synthflow connector in the Claude marketplace.